A backend developer is writing typed code for a weekly activity chart. He reads the organization's summary data from Claude's analytics and wants to know what type represents one day of it.

In the Claude API's beta Analytics API, the response from /summaries is made up of per-day entries, and each entry is a `BetaAnalyticsSingleDayActivitySummary` object. One object stands for one day.

For his chart, he types each daily item in the /summaries response as `BetaAnalyticsSingleDayActivitySummary` and plots one point per entry. He should keep it apart from the other daily objects in the same Analytics API, such as `BetaAnalyticsProjectActivity` for per-project data or `BetaAnalyticsSkillActivity` for per-skill data, since the summary type is the one tied to /summaries.